**Opening a session that started in a private Slack channel**

If a colleague can open a session link on claude.ai and you can't, check whether the work began in a private Slack channel you haven't joined. Those sessions are limited to the channel's members plus whoever started the session, so the fix is to request an invitation to the channel. Public-channel sessions are open to every workspace member whose account is in the paired Claude organization. These rules apply to sessions that Claude Tag, Claude in Slack, runs from a channel.